**Finding the Google Cloud caller and project for a flagged message**

A team investigating a Safety Case on Claude Models on Google Cloud (Anthropic managed) may want to know which caller sent a flagged message and which project was involved. Reading the message through the beta Safety Cases API answers both when a sender was recorded: look in `provider.project_number` for the project's number and in `subject` for the caller's identifier. These fields sit in the result's `actor`, which on this platform is a `federated_actor`.